Claude can keep reading a member's mail even after `Mail.Read` has been unselected. Microsoft Entra hands the application every permission approved for it, whether or not the app asked for it at sign-in. Cutting off that content takes revoking each permission able to read it, `Mail.ReadWrite` and other `ReadWrite` permissions included, or giving a group less read access. This caveat applies to the pre-selected **Default** permissions under **Access** on the Microsoft 365 connector card for Claude Desktop in Claude for Government.